# Claude Code on Amazon Bedrock: An Overview

Claude Code can reach Claude models through Amazon Bedrock, using an AWS account. For the Claude Code CLI and the IDE extensions, there are two ways to set this up. The login wizard is an interactive sequence of prompts inside Claude Code. Manual setup configures the same connection through environment variables.

The choice depends on who is being set up. A person signing in with their own Amazon Bedrock credentials uses the wizard. Manual setup suits cases such as CI or a scripted enterprise rollout. A team that deploys Claude Code on Amazon Bedrock should follow the manual steps and pin its model versions before rolling out.

## What must exist first

Either route assumes three things on the AWS side:

- An AWS account that has Amazon Bedrock access enabled.
- Access in Amazon Bedrock to the Claude models you want, for example Claude Sonnet 4.6.
- Appropriate IAM permissions.

An installed and configured AWS CLI is optional. You need it only when you have no other mechanism for getting credentials.

## The Desktop app is configured separately

The **Code** tab of the Claude Desktop app has its own procedure, in which the app itself is configured for Amazon Bedrock. Who does the work depends on how the app was installed. If your organization installed it, ask your administrator to configure it for Amazon Bedrock. If you install it yourself, follow the single-machine setup steps and enter the connection and model values for Amazon Bedrock.